During esports tournaments, a draft-advice agent has to answer coaches between picks. After a model upgrade that sent only the new model's ID, it is no longer in its quicker mode, and its effort level isn't the one that the developer saw when calling the same model through the Messages API.

Both symptoms come from how Claude Managed Agents (beta) treats settings left out of a `model` update. An omitted `speed` becomes `"standard"`. To keep fast mode, which is billed at premium prices, send `"speed": "fast"` on a model that supports it.

An omitted `effort` gets a default level for the new model, provided that model takes an effort level, and this default might differ from the model's Messages API default. Choose the level again, starting from the new model's recommended level, and send it explicitly. In C# and Go the fields are `Speed` and `Effort`.